**What can I leave out when time is short?**

*Need to finish a results page beyond `report.html` for a Claude API eval hillclimb today. The chart and the side-by-side transcript viewer are still on my list. Are they mandatory?*

Neither one is. The chart is optional. Should you add one, it plots only what was tried in each round of the hillclimb, the loop of proposing and scoring changes, and it keeps the rounds in order. The side-by-side transcript view is an extra that gets built only when the user asks for it. Without that request, transcripts stay as links, and test-split (held-out) transcripts stay links in any case.